Over 900,000 research articles from more than 300 Life Sciences journals are open to Claude users through one Wiley integration. A biologist looking for journal literature inside Claude would therefore turn to the Scholar Gateway connector (Beta), whose datasets span key STEM subjects in addition to this Life Sciences material. All of the content available in the Beta comes from Wiley, and a Wiley subscription is needed to use it.